The UI State and Components System of the email-agent demo (anthropics/claude-agent-sdk-demos) is built on a separation between two concerns. State management deals with the data, and rendering deals with presentation. Actions and listeners are the parts that update the state. Components are the parts that visualize it. In practice, an action reads and saves the data, and a React component receives that data and draws it.